The status in the terminal reads `enabled`, and the backend lead for a fleet-maintenance log summarizer wants to close the migration ticket. The company plans to serve qualifying business customers with Claude on Amazon Bedrock without their requests being stored.

That status means the AWS account is opted in to zero data retention (ZDR), and work remains:

1. Check the models in use, in each AWS region the company uses.
2. Set the account's retention mode to `none` where the check allows it. Leave the mode alone and contact the Anthropic account team if a model's `allowed_modes` lacks `none` or the account or project serves Claude Fable. Ask the team first if it's set up for Enterprise Frontier Safeguards.
3. Ask the Anthropic account team to confirm that ZDR is on.

Eligible end customers' traffic moves into the account only after that confirmation.